**Q: I don't like cluttering shared spaces, so I send everything to Claude in DMs or our private channel. Any downside?**

There is one. In Claude Tag, a direct message (DM) is right for work that is only yours, and a private channel is right for work that is only a group's. Used for everything else, they keep work private that did not need to be.

With a DM, the answer and any corrections that Claude saves stay with you. You also give up what a public channel offers: colleagues who read the answer without asking again, add context, fix a detail or continue the task while you are away. Before each request, consider who the work is for, and choose the public channel when more than one place fits.